By default, a search over accounts already in Common Room (`Organization` records) stays inside the user's "My Segments", unless that user requests something broader. Claude gets those segments by fetching the `Me` object. A separate question, which filters are available on each object type, is answered by `commonroom_get_catalog`. Both instructions are written into the prospect skill of the partner-built Common Room plugin in the anthropics/knowledge-work-plugins repository.